**The alert-editor extension**

The alert-editor extension is an opt-in install mode offered by the `oncall-setup` skill in Anthropic's oncall-kit. It gives Claude a separate write credential to the alerting tool that is additive-only. Claude may create a new rule after explicit per-rule approval in the channel, may never modify, delete or silence an existing rule, and logs every write to `lessons.md`. A team that opts in has the choice recorded in `ONCALL.md` and in the access posture of `STACK.md`.